A new maintainer spots a pull request that would stop people's existing infrastructure configurations from working, and her first draft of a comment says only "this looks like it breaks things." In Anthropic's anthropics/terraform-provider-anthropic repository, that is too little. The repository's REVIEW.md, under the heading "What to write", asks that a breaking-change finding name three things. The first is the resource type and attribute path affected. The second is the class of break, such as "The configuration is no longer valid" or "The same configuration plans differently". The third is what an existing user sees, put in Terraform's terms. A breaking change there means anything that makes existing configurations, recorded state or an apply work worse with a provider built from the head than with one built from the base. She rewrites the comment to cover all three items.